Tomás, a backend developer at a game studio, is writing a helper that places teammates into the studio's Workspaces. His first draft builds one JSON object holding the user, the role and the Workspace, and he can't work out what URL to send it to.

The Claude API's Create Workspace Member endpoint (a beta organization endpoint) expects the Workspace in the URL itself. The Workspace's ID is the string path parameter `workspace_id`, so it does not belong in the request body. The body carries only `user_id` and `workspace_role`.

```bash
curl https://api.anthropic.com/v1/organizations/workspaces/wrkspc_01AbCdEfGhJkLmNpQrStUvWx/members \
    -H 'Content-Type: application/json' \
    -H "Authorization: Bearer $ANTHROPIC_API_KEY" \
    -d '{
          "user_id": "user_01WxYzAbCdEfGhJkMnPqRsTu",
          "workspace_role": "workspace_developer"
        }'
```

Tomás moves the Workspace ID out of his JSON and into the segment between `workspaces/` and `/members`.